Suppose an export job loses its credential and calls `GET /v1/compliance/activities` with no key. A handler waiting for 401 Unauthorized would miss the problem, because the Claude Compliance API answers with a 404 instead. The same 404 follows a key of another type, meaning anything other than a Compliance Access Key or an Admin API key. Only the organization settings and Security posture endpoints are exempt from this rule. The name of the case is Request not authenticated.